**The next event isn't necessarily the result**

After `agent.custom_tool_use`, the stream might show `session.status_idle`, a `user.message` and an `agent.message` before the matching `user.custom_tool_result` appears. Being next to each other says nothing reliable about which result belongs to which call. This is normal for Claude Managed Agents (beta) sessions with async tools, where calls run while the agent does other work, and the dependable link between the two events is the call's ID.